Lena looks after a nightly job that calls Claude Code. On bad nights a request times out, gets sent again, and the job drags on. Her workaround is an outside timer that kills the whole process, but she would sooner see a quick failure that her scheduler can act on.

For non-streaming requests, meaning those whose response isn't streamed, Claude Code v2.1.285 or later offers `CLAUDE_CODE_NONSTREAMING_TIMEOUT_RETRIES`. It limits how many times Claude Code re-sends such a request after it times out. With `0`, the request fails on the first timeout.

```json
{
  "env": {
    "CLAUDE_CODE_NONSTREAMING_TIMEOUT_RETRIES": "0"
  }
}
```

Lena places this in `~/.claude/settings.json`. Claude Code reads variables under `env` directly from the file, so the limit takes effect no matter how the scheduler launches `claude`.